**Components of OG Ads Manager**

OG Ads Manager, a plugin in the Claude marketplace, has these components named under "What's included" in its listing: `ai-server`, `analytics-search`, `apple-ads`, `business-profile`, `chatgpt-ads` and `client-reporting`. Each one works with Opus Growth. The `ai-server` component concerns websites hosted on Opus Growth AI Server, and the other five are each described as doing their work "with Opus Growth".